Every anomaly found while preparing payroll affects what a particular person is paid. One blanket "looks good?" covering all of them is therefore ruled out, and the owner is taken through each flag separately by the `payroll-prep` skill. This one-at-a-time review is a gate in the run-staging step of plan-payroll, the skill in Anthropic's Small Business plugin that checks cash, chases overdue invoices and prepares the run.